# Decision Guide: Which Browser Action Fits the Job?

The browser toolset of the Claude Messages API includes `get_page_text`, `find`, `form_input` and `file_upload`. Each one answers a different need on a web page.

**The goal is to read.** `get_page_text` returns the page's visible text content as plain text and prioritizes article content. It suits articles, documentation and other text-heavy pages. Its input, `BrowserGetPageTextInput`, has a single field, the optional `tab_id`.

**An element has to be located.** `find` takes a natural-language description, for example "add to cart button" or "search bar", and returns as many as 20 matches. The matches come with element references, which are strings such as "ref_7" that identify elements on the page.

**A form control needs a value.** `form_input` handles input, textarea, select and checkbox elements. Checkboxes are set with a boolean, and selects are set with an option value or text.

**A file-input element needs files.** This is the job of `file_upload`, whose call appears as a `BrowserFileUploadToolUseBlock` with `name: "file_upload"`. Its `BrowserFileUploadInput` sets the element's value to one or more files. The target has to be an element reference, and the input must include at least one of `paths` or `document_ids`.

**More than one tab is open.** The inputs of `find`, `form_input` and `get_page_text` each accept an optional `tab_id`, typed as a string or null, that names the tab to act on. When `tab_id` is omitted, the action defaults to the active tab.